Carmen coordinates volunteers for a food bank. Her organisation's Slack workspace has Claude Tag, the product that adds Claude to the workspace as a member, but Claude isn't in the channel where she organises weekend shifts. She is about to email an administrator and wait.

She can do this herself, since a user, a teammate or an admin can each add Claude to a channel. Carmen opens the shifts channel and types this in the message box:

```
/invite @Claude
```

She can then tag Claude in the channel with a short question, and Claude replies in that thread. Should no reply appear, the next step is to ask whoever manages Claude Tag for that channel to turn Claude on for it, and to try again afterwards.